**The key page in the runbook seems to be gone**

A newly hired systems administrator follows his predecessor's runbook for Claude for Government. It tells him to create a key on the tenant portal's **Compliance API keys** page, but he can't find a page with that name.

Release 2026.12.16.1 renamed the page **Admin API keys** wherever tenant usage keys are available. Tenant usage keys are a beta feature from the same release that lets a script read usage and estimated cost across a tenant's organizations through the Analytics API. The rename applies only where those keys are available.

The runbook needs a second correction as well. Since that release, the administrator chooses what each new key on the page can read. He opens **Admin API keys** in the tenant portal, creates the key, and selects the read access that matches what the key is for.